Safety Case files that aren't summaries, a group that includes your team's responses, are the long-lived contents of an Enterprise Frontier Safeguards (EFS, in beta) customer-owned storage bucket on Amazon S3. The setup file's lifecycle rules expire them after 2,555 days, about 7 years. When one of these files gets a newer version, the earlier version is kept for 2,555 days measured from the moment it ceased to be current.